**Q: I'm curious how small the summary gets. If my agent has read a big stack of files, does Claude API compaction shave off a bit, or is it drastic?**

It can be drastic. In the Claude Cookbook demo from March 20, 2026, a research agent read eight files of roughly 27,000 tokens each, in two batches of four. Compaction (the `compact_20260112` context edit, beta `compact-2026-01-12`, with a 180,000-token trigger) fired at turn 4 and replaced all prior turns with a summary of about 2,783 tokens.

Context had measured 169,164 tokens at turn 3. On turn 5, right after compaction, it was 5,635 tokens. Compression that strong is lossy: the gist of the files survived in the summary, while verbatim details did not.